Why would sessions of one agent in Claude Managed Agents cost 10% more for model requests than sessions of another agent on the same model? One explanation is in the agent's model configuration. If it pins `inference_geo` to `"us"`, which keeps model inference on US-based infrastructure, model requests in the sessions running that agent are billed at 1.1x the standard rate. The geography can be overridden when a session is created. The parameter is supported on Claude 4.6 and later models.